**Q: So I've got this CSV full of customer contacts, and our CRM makes me add them by hand through a web form, one after another. Is there any way Claude Code could do the typing for me?**

Yes, repetitive data entry is one of the jobs Claude Code handles when connected to Chrome through the Claude in Chrome extension. Name the file, the site, and the fields:

```text
I have a spreadsheet of customer contacts in contacts.csv. For each row,
go to the CRM at crm.example.com, click "Add Contact", and fill in the
name, email, and phone fields.
```

Claude reads the local file, navigates the web interface, and enters the data for each record. It shares your browser's login state, and it pauses for you at a login page or CAPTCHA.